**How to Connect a Bot to Zoom RTMS from a Webhook**

These steps follow the quick-overview code in the partner-built Zoom plugin for Claude (repository anthropics/knowledge-work-plugins). RTMS is the WebSocket channel through which a bot receives a meeting's live media and events.

**1. Prepare.** Configure a webhook subscription for `meeting.rtms_started` and deploy the bot infrastructure before runtime.

**2. Handle the webhook.** According to the plugin's guide, the event contains `rtmsSessionID` and `meetingUUID`. The sample handler at `POST /webhooks/zoom` pulls both out of `payload.object`, starts the connection and answers with HTTP 200.

```javascript
app.post('/webhooks/zoom', (req, res) => {
  const { event, payload } = req.body;

  if (event === 'meeting.rtms_started') {
    const { rtmsSessionID, meetingUUID } = payload.object;
    connectToRTMS(rtmsSessionID, meetingUUID);
  }

  res.status(200).send();
});
```

**3. Open the socket and subscribe.** Using the Node `ws` package, connect to `wss://rtms.zoom.us/ws`. Two headers go with the request: `Authorization` holds the Bearer access token, and `X-Zoom-Session-ID` holds the session ID from the webhook. When the socket opens, send a `subscribe` message that names the media types.

```javascript
const WebSocket = require('ws');

async function connectToRTMS(sessionID, meetingUUID) {
  const token = await getAccessToken();

  const ws = new WebSocket('wss://rtms.zoom.us/ws', {
    headers: {
      'Authorization': `Bearer ${token}`,
      'X-Zoom-Session-ID': sessionID
    }
  });

  ws.on('open', () => {
    ws.send(JSON.stringify({
      type: 'subscribe',
      mediaTypes: ['audio', 'transcript', 'chat']
    }));
  });
}
```

**4. Dispatch messages.** Parse each incoming message as JSON and branch on `message.type`. The sample has cases for `audio`, `transcript`, `chat`, `participant_joined` and `participant_left`.

This code is only an overview. The guide directs readers to `rtms/examples/rtms-bot.md` for the comprehensive implementation.